The "Current session" badge in Claude marks the session that the user is using right now. It appears in the Active sessions list under Settings > Account, where Claude shows all devices and browsers logged in to the account. In the updated Settings layout, that list is titled "Where you're logged in."